**Q: To get our ten most-invoked plugins, do I need to set descending order myself? I thought the endpoint always sorted ascending.**

You don't need to. On the Claude API's beta `GET /v1/organizations/analytics/plugins` endpoint, the default direction depends on the sort field. It is `asc` for the endpoint's own sort column, `plugin_name`, but `desc` when `order_by` names a metric, which gives you a top-N ranking:

```
GET /v1/organizations/analytics/plugins?date=2026-03-02&order_by=invocation_count&limit=10
```

Set `order` to `asc` or `desc` to choose the direction yourself. It applies to `order_by`, or to the default sort field when `order_by` is omitted. Sending `order` without `order_by` returns 400 if the request also has `group_by[]` or a filter on `product`, `rbac_group_id` or `user_id`.